# Design note: getting a better answer from Claude Code

**Problem.** A rate limiter written in a Claude Code session needs more scrutiny before it merges. Four approaches were considered, all for current Claude models.

**Option 1: add `think hard`, `think harder` or `be thorough` to the prompt.** Rejected as the main lever. None of these is a keyword. Claude treats them as regular prompt text, which shifts its behavior inside the existing effort setting and never lifts that setting. The effort setting is the control for how much reasoning Claude applies.

**Option 2: use `ultrathink`.** Accepted for individual hard turns. It still functions, asking for deeper reasoning on that turn alone while the effort setting stays where it was.

**Option 3: delegate the same task to a subagent.** Rejected. A subagent is a helper to which Claude hands work, and giving it an identical task produces no better result. Protecting the context window is seldom a reason to use one now either. Subagents earn their extra token cost in parallel work, in absorbing noisy output and in independent review.

**Option 4: open a second session as reviewer.** Accepted. A fresh reviewer helps because it has not seen the reasoning behind the code, which is different from delegating.

**Procedure.** Session one writes the rate limiter. Session two starts in the same checkout, without having watched the code being written, and receives a prompt such as:

```text
review @src/middleware/rateLimiter.ts
```

The findings reach session one in either of two ways: paste them in, or ask the reviewing session to send them.